Asking Claude about store, customer, payment, accounting or warehouse data held in Shopify, Amazon Seller Central, Klaviyo, HubSpot, Salesforce, GoHighLevel, Stripe, QuickBooks or BigQuery is possible through the Windsor.ai plugin. All nine systems appear on the plugin's page in the Claude marketplace under the data that can be queried, next to its advertising, analytics and social sources.